**Element refs on an infinite-scroll table**

*Claude Opus 5.5 with the browser use tool handles our static pages by element reference, but on a long data grid that redraws as you scroll, it takes screenshots instead. Is my executor broken?*

Probably not. Element references in `browser_toolset_20260801`, the handles such as `ref_3` that identify page elements, are best-effort. Three kinds of highly dynamic page might not expose stable ones: virtualized lists, interfaces rendered on a canvas, and pages that re-render on scroll. Your grid fits that description. On such pages, Claude Opus 5.5 and the other supported models fall back to screenshots and coordinate clicks. Your executor therefore needs the screenshot and coordinate path working as well as the reference path, since the tool uses both.